**Two HackerOne links in Claude Code's security policy, compared**

Anthropic publishes a security policy for Claude Code, its terminal-based agentic coding tool, as `SECURITY.md` in the `anthropics/claude-code` repository on GitHub. The document is brief and points to two addresses on HackerOne, where Anthropic's security program is managed. Each address has its own job.

| | Submission form | Program page |
|---|---|---|
| Heading in `SECURITY.md` | Reporting Security Issues | Anthropic Bug Bounty |
| Purpose | Reporting a validated vulnerability in Claude Code | Defining Anthropic's Bug Bounty Program Guidelines |
| Address | https://hackerone.com/4f1f16ba-10d3-4d09-9ecc-c721aad90f24/embedded_submissions/new | https://hackerone.com/anthropic |

A researcher who has confirmed a flaw in Claude Code and wants to tell Anthropic about it needs the first address. The policy asks that any validated vulnerability be reported through that form. Someone who instead wants to know the terms of the bug bounty needs the second address, because the repository file names the guidelines and leaves their definition to the HackerOne program page.

Both links follow a statement of Anthropic's position. According to the policy, Anthropic treats the security of its systems and of user data as its top priority. The same paragraph addresses the people who find problems: "We appreciate the work of security researchers acting in good faith in identifying and reporting potential vulnerabilities." That sentence speaks of potential vulnerabilities, while the request to use the submission form is worded for validated ones.